**Should the test output go in my reply to `wait`?**

*Claude is parked on a `wait` call, so I guessed that the results belong in that call's answer.*

They belong to the original call. With async tools on the Claude Messages API (Claude Opus 4.8 and newer), you send a single `user` message with two `tool_result` blocks once the work completes. One answers the wait call, and the other delivers the outcome for the slow tool:

```json
{ "role": "user", "content": [
  { "type": "tool_result", "tool_use_id": "toolu_02", "content": "A result arrived." },
  { "type": "tool_result", "tool_use_id": "toolu_01", "content": "227 passed, 1 failed: test_login" }
] }
```

Here `toolu_02` is the `wait` call, and `toolu_01` is the `run_tests` call that you first answered with `status: "running"`. The second block has no `status`, so it ends that call.